# Decision guide: deployment and tool pattern for an MCP server

Anthropic's build-mcp-server skill, part of the mcp-server-dev plugin, includes a decision matrix that pairs each scenario with a deployment model and a tool pattern for a Model Context Protocol (MCP) server.

**Terms.** An *MCP app* adds interactive widgets rendered in chat. *MCPB* is a local server packaged with its runtime, so users do not need Node or Python installed. *Local stdio* is a script launched through `npx` or `uvx` on the user's machine. *One-per-action* gives each operation its own tool, while *search + execute* exposes one tool for finding actions and another for running them.

**Is the target a SaaS API?**
- When the API is small, deploy over remote HTTP and use one tool per action.
- When it is large, with 50+ endpoints, keep remote HTTP but switch to search + execute.
- When it needs rich forms or pickers, build a remote MCP app with one tool per action.

**Is the target a local desktop app?**
- To drive the app, choose MCPB with one tool per action.
- If the app also needs in-chat UI, choose an MCP app packaged as MCPB, again with one tool per action.

**Does the server read or write the local filesystem?** The matrix recommends MCPB. It fixes no tool pattern here, because the pattern depends on the size of the action surface.

**Is it a personal prototype?** Use local stdio with whatever tool pattern is fastest.